**I've used inline code assistants that only look at the file I have open. Is Claude Code limited the same way? My auth bug spans several files.**

No. Inline code assistants of that kind see only the current file, whereas Claude Code sees your whole project and can work across it.

Take a request like "fix the authentication bug." Claude searches for the relevant files and reads multiple files to understand the context. It then makes coordinated edits across them and runs tests to verify the fix. Committing is the step that depends on you: Claude commits the changes if you ask it to.